**Worked Example: Reading a List Workspaces Response**

A successful call to `GET /v1/organizations/workspaces` in the Claude API's beta organization API returns status 200 and a body like this example:

```json
{
  "data": [
    {
      "id": "wrkspc_01AbCdEfGhJkLmNpQrStUvWx",
      "archived_at": "2024-11-01T23:59:27.427722Z",
      "compartment_id": "f8a7b6c5-4d3e-4f1a-8b9c-0d1e2f3a4b5c",
      "created_at": "2024-10-30T23:58:27.427722Z",
      "data_residency": {
        "allowed_inference_geos": "unrestricted",
        "default_inference_geo": "global",
        "workspace_geo": "us"
      },
      "display_color": "#6C5BB9",
      "external_key_id": "ekey_01SDCCSbTxrXDpWc1phhtcfK",
      "name": "Workspace Name",
      "tags": {
        "env": "prod",
        "team": "platform"
      },
      "type": "workspace",
      "user_profile_id": "uprof_01SDCCSbTxrXDpWc1phhtcfK",
      "inference_data_privacy": {
        "human_review": { "type": "disabled" },
        "safeguards_storage": { "type": "internal" },
        "transcripts_storage": { "type": "internal" }
      }
    }
  ],
  "first_id": "first_id",
  "has_more": true,
  "last_id": "last_id"
}
```

Start with the outer layer. The `data` array contains `BetaWorkspace` objects, and `first_id`, `last_id` and `has_more` describe the page. Because `has_more` is `true`, further results exist in the requested direction.

Inside `data`, the object's `type` is `"workspace"`. Three identifiers carry recognizable prefixes: `id` begins with `wrkspc_`, `external_key_id` with `ekey_`, and `user_profile_id` with `uprof_`. The `compartment_id` has no such prefix in this example. Two timestamps appear, `created_at` and `archived_at`, next to `name`, `display_color` and the key-value pairs in `tags`.

Two fields hold nested objects. Under `data_residency`, this Workspace shows `"unrestricted"` for `allowed_inference_geos`, `"global"` for `default_inference_geo` and `"us"` for `workspace_geo`. These are plain strings here. Under `inference_data_privacy`, each entry is itself an object with a `type`: `human_review` is `"disabled"`, while `safeguards_storage` and `transcripts_storage` are both `"internal"`. Code that reads the review setting therefore uses the path `inference_data_privacy.human_review.type`.

All of these values are examples from one Workspace.